**Q: I'm new to security tooling, and a colleague keeps bringing up JupiterOne as something we could add to Claude. What is JupiterOne itself, apart from the connector?**

Its Claude marketplace listing describes JupiterOne as an agentic risk management platform. According to that listing, the platform maps four kinds of things: your cloud resources, your identities, your devices and your vulnerabilities. It also maps the relationships between them, and it puts all of this into a queryable graph, meaning a structure of connected items that you can ask questions of. The JupiterOne connector for Claude is the piece your colleague means by adding it to Claude: it lets you work with that graph in natural language.